**Quality bar for `/research` in the research-agent demo?**

The `/research` command in Anthropic's claude-agent-sdk-demos repository ends with a Quality Standards list of four items:

```
## Quality Standards
- Minimum 3 sources per subtopic
- Include diverse perspectives
- Flag areas where information is uncertain or conflicting
- Note knowledge gaps for potential follow-up
```

The minimum of 3 sources applies to each subtopic, meaning each of the 2-4 angles into which Claude is told to break the topic. The last two items concern the limits of the findings: uncertain or conflicting information should be flagged, and gaps in knowledge should be noted for potential follow-up. The list follows the five-step strategy in `research-agent/.claude/commands/research.md`.